**Deprecated Claude models listed for `bedrock-runtime`**

Claude Opus 4.5, Claude Opus 4.1 and Claude Sonnet 4.5 are marked deprecated in Anthropic's model table for Amazon Bedrock's `bedrock-runtime` endpoint.

| Model | Base ID | Prefixes |
| :-- | :-- | :-- |
| Claude Opus 4.5 | `anthropic.claude-opus-4-5-20251101-v1:0` | `global`, `us`, `eu` |
| Claude Opus 4.1 | `anthropic.claude-opus-4-1-20250805-v1:0` | `us` |
| Claude Sonnet 4.5 | `anthropic.claude-sonnet-4-5-20250929-v1:0` | `global`, `us`, `eu`, `jp`, `au` |

A request places one of the supported routing prefixes and a period before the base ID. Amazon Bedrock's model lifecycle page gives current retirement dates.